A farm-equipment distributor's data team has a rule of thumb: if today's haul of Claude activity records is within 20 percent of last week's, the export counts as complete. The rule raises false alarms on quiet days, and a normal-looking number reassures everyone without proving anything.

The records come from the Activity Feed of the Compliance API on Claude Platform, and activity volume is not a valid completeness check there. Some types, such as `claude_chat_viewed`, follow each app's loading pattern, so their absence does not on its own mean lost data.

Two mechanisms replace the rule. The first is the paginated traversal: paged correctly until `has_more` is `false`, it returns every activity at least once. The second is the overlap or reconciliation pass used with window polling, which fetches periods bounded by `created_at.gte` and `created_at.lt`. Deduplicate repeated records on the activity `id` field.